**Opting out of a team's security plugin in Claude Code**

One developer can opt out of automatic security reviews that a team enabled in `.claude/settings.json` without changing anything for colleagues. Claude Code records the opt-out as an override in `.claude/settings.local.json`, and the checked-in settings stay as they were. This is what happens when the security-guidance plugin is uninstalled through `/plugin`. If the goal is removal for the entire team, that same dialog offers to take the plugin out of the shared `.claude/settings.json`.